Access to a good editor was something very few people had before AI, while high-quality writing assistance is now instantly available to anyone. That claim belongs to Nathan Baschez, who made it in Anthropic's case study of the company he founded, Lex, a writing platform that uses Claude to help writers improve their content.